**A colleague says we can raise `workflows.max_open_runs` to 50 once our self-hosted Claude Managed Agents deployment is on Postgres. Is that right?**

No. Some dynamic workflow limits have a higher maximum with `store.backend: postgres`, but this one has a single range, from `1` to `10`. The default is `10`, so you can only lower it.

The setting is the largest number of workflow runs that one session can have open. When a session reaches that number, the server refuses to start another run for it. If you want a tighter bound, such as three open runs per session, set `workflows.max_open_runs` to `3` in the server's settings file and restart the servers. Its environment variable is `CMA_WORKFLOWS__MAX_OPEN_RUNS`.